An output format definition is the part of a Claude prompt that states precisely how the response should be shaped. It can be written in JSON, in XML or as a custom template. Anthropic recommends defining it precisely so that Claude follows every output formatting element the developer requires. When the goal is JSON that follows a schema, structured outputs is the feature to use instead, unless more flexibility is needed than a schema allows.